Two packages in Oleg's monorepo give Claude contradictory naming rules, a third still describes a build tool that was removed, and the top-level instruction file has no owner. Individual developers patch their own corner and the drift continues.

These are per-directory CLAUDE.md files, the instruction files that Claude Code always loads for an area, and they can become hard to govern as a codebase grows. The fix typically falls to the team that maintains the repository's Claude Code setup, which here is Oleg's, rather than to each developer.

His team moves conventions and reference content out of CLAUDE.md and into mechanisms that load on demand. Skills hold reference material that Claude loads only when relevant. Plugins are versioned bundles of skills, hooks, and commands owned centrally. MCP servers can expose an existing code search or RAG index as a tool that Claude queries instead of reading files.